**Q: I use the Claude Code extension in VS Code with an API key rather than a plan with limits. Where do I see what a session has cost?**

Look in the Account & usage dialog or in the session manager. Claude Code 2.1.277 (September 18, 2026) added the session's cost and token usage to both places in the VS Code extension.

The figures were added where plan limits do not apply: Vertex, Bedrock, Foundry, and API key use. Your API key setup is on that list, so both the cost and the token usage show for your session on 2.1.277 or later.